Accelerating its contribution to society is the purpose Rakuten attaches to its use of AI agents, and the means is to become an entity that makes innovation cost less. Yusuke Kaji, General Manager of AI for Business at Rakuten, set this out as the end state the company is building towards, speaking with Anthropic about Claude Managed Agents, which Rakuten uses to deploy specialist agents across its business functions.